**Compaction on demand and the `thread` field**

Compaction on demand is not available with message threads, the Claude Messages API beta (header `message-threads-2026-08-12`) for conversations kept on the server. A request carrying `thread` gets a 400 in two situations: when it sets the `compaction` parameter, and when it sends a `compaction` block with the `compact-2026-09-04` beta header. To shorten a threaded conversation, write a summary in your own code and start a new thread from it.